To have Claude requests routed dynamically but within one geographic area on Google Cloud, use a multi-region endpoint of Claude Models on Google Cloud (Google managed). This type is offered alongside global endpoints from Claude Haiku 4.5, Opus 4.5 and Sonnet 4.5 onward. Model version matters for the remaining type: Claude Sonnet 4.6 and earlier models are the ones for which the Google managed platform offers regional endpoints.